**Q: My understanding is that the competitive-brief skill cares more about the "what this means for us" part than the feature tables. Is that correct?**

That is correct. The competitive-brief skill in Anthropic's product-management plugin calls the strategic implications, the "so what", the most valuable part of competitive analysis and says not to skip them. It tells Claude to keep that part of the brief concise and actionable, because this is where the value is for the reader. The tables still have their place. The skill's format instructions tell Claude to use tables for feature comparisons and to give each part of the brief a clear header.